Cost, status and context size broken down per thread help explain a Claude Managed Agents session, and the Console session viewer (restricted to Developers and Admins) shows them with a context-size chart for the current thread and a way to switch threads. They are in the **Threads** tab of the Inspector side panel. Per-tool numbers, namely call counts, failures and median duration for every configured tool, with a jump to any call, are in the **Tools** tab.